Leila runs operations for a small web agency. She keeps a spreadsheet reminding herself to shut down idle remote machines after each coding job, and she asks whether there is any record of what those jobs did.

With Claude Code cloud sessions in Anthropic-hosted environments, the spreadsheet is unnecessary. Automatic cleanup reclaims a session's virtual machine (VM) after a period of inactivity. On her second question, audit logging is in place: every operation in a cloud session is logged for compliance and audit purposes. And when Leila wants a particular session gone rather than idle, she can delete it at any time. These three controls describe Anthropic-hosted environments; sessions routed to a self-hosted environment run on the organization's own infrastructure.